# Incident checklist: a Console Admin API key was pasted into a public repository

Use this checklist when a Console Admin API key for a Claude Console organization has been exposed. The damage depends on whether the key could perform sensitive actions, the Claude Admin API requests that change who has access, weaken protections or move data.

1. **Read the setting instead of guessing.** Open the Security page at https://platform.claude.com/settings/security and find **Allow API keys to perform sensitive actions**. An admin turns this toggle on to let API keys send sensitive requests, and whoever holds a leaked key then has that ability too. It can be on even if nobody on your team touched it, because Anthropic enabled it in some organizations to keep existing scripts working.

2. **Delete the key, but keep the incident open.** Deletion doesn't reverse access that the key already granted. If the toggle was on, the finder could have sent `POST https://api.anthropic.com/v1/organizations/invites` to invite themselves as an admin. That person stays in the organization after the key is gone.

3. **Review members and roles.** Look for admins whom nobody recognizes. Removing a member is `DELETE https://api.anthropic.com/v1/organizations/users/{user_id}`, which is also a sensitive action. To remove an admin, an existing admin can use the access token obtained by signing in with the `ant` CLI. If IP allowlisting is on, send the request from an address on the list. A token from a federation rule can't manage admins, even with the `org:admin` scope.

4. **Decide whether the toggle stays on.** If no tool or job still needs API keys for sensitive actions, turn it off on the same Security page and send those requests with short-lived access tokens.